**A clickable concept before Friday's meeting**

Marisol runs marketing for a small outdoor gear company. She wants to show her colleagues a clickable version of a new campaign page, but all she has is a written description and a few rough sketches on paper.

Claude Design fits this job. It lets a team create on-brand designs, prototypes, and interactive microsites through conversation with Claude, so Marisol describes what she wants in words and refines it by continuing the conversation.

Claude Design is available on Free, Pro, Max, Ultra, Team, and Enterprise plans. Marisol's company is on a Team plan, and Claude Design is on by default on Team and Enterprise plans. The result reflects her company's brand when the organization has set up a design system first. Without one, the output is functional but generic.